**On-call runbook: the agent halted in a Claude Managed Agents session with async tools**

*Applies to:* Claude Managed Agents sessions created with async tools (beta, select models), in which the agent calls tools through short scripts that Anthropic's servers run.

**Step 1. Identify the cause.** A halt of the agent is called a *stop*. The budget causes one, a refusal causes one, and so do many errors.

**Step 2. Assume that work remains.** A stop halts the agent but usually leaves its scripts open. A quiet agent is not evidence that its tool calls are over.

**Step 3. List the open calls.** A call is *open* until it has a result. A script is *open* until one of two things happens: the server ends it, or its code has completed and none of its calls is open. One call without a result therefore keeps its script open even after the code has finished, unless the server ends the script.

**Step 4. Find the calls that wait on you.** A call *waits on you* while it needs a confirmation or a result from your application. In a self-hosted sandbox, the term covers a call that needs one from your worker. The client is required to answer each such call when its event arrives. A client written for sessions without async tools might need an update to do this.

**Step 5. Look hardest at risky tools.** Safe use of async tools matters most where a tool takes a step such as a deploy or a payment, or where the application relies on approvals. It should be worked out before a client is built. If yours skipped that review, record it as a follow-up.